To wrap a real Zoom meeting in a custom web interface, the Zoom plugin in anthropics/knowledge-work-plugins points to the Meeting SDK Component View through its guide "Custom Meeting UI (Web)". Weighing the Video SDK against related components for custom session UX is handled in "Custom Video". Delivering a Video SDK-based interface faster with the UI Toolkit is the topic of "Prebuilt Video UI". These guides are indexed in the plugin's cross-product reference skill, `zoom-general`.